**When a new file shows up in an MCP skill's folder**

A Model Context Protocol (MCP) host may see a file in a live listing that was not in the manifest it retained when loading the skill. That file stays outside the skill for now. To reach it, the host refreshes the skill entry, which `skills/get` can do, and obtains whatever user approval is required. The Skills extension forbids adding to the retained manifest, or presenting such files as skill content, on the strength of a `resources/directory/read` result.